# Runbook: create a deployment over HTTP and confirm its fire times

**Scope.** Operators who create Claude Managed Agents scheduled deployments (cron-triggered agent sessions, in beta) from a shell rather than an SDK.

**Step 1: send four headers.** SDK methods under `client.beta.deployments.*` and `client.beta.deployment_runs.*` set the beta header automatically. curl does not, so the command lists it explicitly. The body passes the agent and environment IDs as strings.

```bash
curl -fsSL https://api.anthropic.com/v1/deployments \
  -H "x-api-key: $ANTHROPIC_API_KEY" \
  -H "anthropic-version: 2026-10-21" \
  -H "anthropic-beta: managed-agents-2026-04-01" \
  -H "content-type: application/json" \
  -d @- <<EOF
{
  "name": "Friday backlog escalation",
  "agent": "$AGENT_ID",
  "environment_id": "$ENVIRONMENT_ID",
  "async_tools": {"type": "enabled"},
  "initial_events": [
    {"type": "user.message", "content": [{"type": "text", "text": "Escalate stale tickets."}]}
  ],
  "schedule": {"type": "cron", "expression": "0 20 * * 5", "timezone": "America/New_York"}
}
EOF
```

**Step 2: record the ID.** The response is a deployment object whose `id` begins with `depl_`, as in `depl_01xyz`. A newly created example reads `"status": "active"` and `"paused_reason": null`. Its `schedule` repeats `type`, `expression` and `timezone`, and shows `"last_run_at": null`.

**Step 3: compare the next fire times with the plan.** `schedule.upcoming_runs_at` holds UTC timestamps. For the expression and timezone above, an example value is `["2026-05-09T00:00:00Z", "2026-05-16T00:00:00Z", "2026-05-23T00:00:00Z"]`. These dates are Saturdays in UTC and correspond to 8:00 PM Friday in New York. A mismatch with the intended day or hour means that the schedule did not parse the way the author expected.

**Caution.** The listed times are the configured schedule. Actual execution is jittered by up to 15% of the interval between runs, with a floor of 5 seconds and a cap of 9 minutes.